**I'm tired of re-explaining my team's context every time. How does Zapier keep its Claude Cowork homepage process repeatable?**

Joe Stych, Head of Product Marketing at Zapier, credits custom skills: reusable instructions that encode how his team writes and thinks about positioning. Because the product marketing context travels with the tool, he does not re-prompt from scratch each time. He pairs that with a habit. Stych calls treating Cowork as a conversation that ends the biggest mistake people make, so at the end of every working session he asks, "what should we remember from this?" Claude captures the answer, he said, so that everything compounds and each session makes the next one smarter.